It is late in an on-call shift, and Marisol, a site reliability engineer, needs to check one teammate's membership in a Workspace. She has a terminal open and has no wish to write a program for a single question.

A one-off curl command against the Claude API answers it. The endpoint is Get Workspace Member, from the beta organization section of the reference. Marisol sets three shell variables, `WORKSPACE_ID`, `USER_ID` and `ANTHROPIC_API_KEY`, and then runs:

```bash
curl https://api.anthropic.com/v1/organizations/workspaces/$WORKSPACE_ID/members/$USER_ID \
    -H 'anthropic-version: 2026-10-21' \
    -H "Authorization: Bearer $ANTHROPIC_API_KEY"
```

The two IDs go into the URL on `api.anthropic.com`. The first `-H` flag sends the optional `anthropic-version` header, and the second passes her API key as a bearer token. A successful call returns a `BetaWorkspaceMember` object describing that teammate's membership.